**I approved my custom tool's call in Claude Managed Agents with `result: 'allow'`, and nothing ran. Shouldn't the platform execute it once I allow it?**

For a custom tool, allowing the call and running it are separate steps, and both belong to your client. When an `agent.custom_tool_use` event arrives with `evaluated_permission === 'ask'`, your `user.tool_confirmation` settles the permission question only. It does not execute anything. After you allow the call, your own code still has to run the tool. The session waits on the outcome, which the client sends as a `user.custom_tool_result` event. If your handler ends right after the confirmation, add the execution step for `agent.custom_tool_use` events.